**Q: I'm new to patent work. The ip-legal invention screen keeps saying it isn't a patentability opinion. What would a real one need?**

According to the `invention-intake` skill in Anthropic's ip-legal plugin (anthropics/claude-for-legal), a patentability opinion requires three things: a prior-art search, full claim construction, and the judgment of a registered patent attorney or agent. The skill supplies none of them. It performs no search of the prior art and constructs no claims, and it describes itself as a screen by a non-specialist. When a disclosure passes the screen, the finding is that it warrants a prior-art search and review by a registered practitioner.